Some of the property descriptions that Yusuf's real-estate site gets from `claude-haiku-4-5` end neatly, and others break off mid-sentence. He wants to know what makes Claude quit writing.

When handling a request through the Anthropic API, Claude checks three conditions after each token (chunk of text) that it generates:

- **Max tokens reached:** it has hit the limit specified in the request.
- **Natural ending:** it generated an end-of-sequence token.
- **Stop sequence:** it encountered a predefined stop phrase.

The response includes a stop reason that says why generation ended, so Yusuf reads it for the broken descriptions. If they ended at the max tokens limit, he sets a limit that suits the length of a full listing. If a stop sequence ended them, he reviews the predefined phrase. The neat descriptions fit the second condition, a natural ending.